A designer wants Claude to work on a virtual desktop of 1920 by 1080 pixels, the size he uses when reviewing layouts, and he asks where that is configured.

In the Anthropic Computer Use Demo from anthropics/claude-quickstarts, two environment variables set the screen size: `WIDTH` and `HEIGHT`. He adds them to the `docker run` command:

```bash
docker run \
    -e ANTHROPIC_API_KEY=$ANTHROPIC_API_KEY \
    -v $HOME/.anthropic:/home/computeruse/.anthropic \
    -p 5900:5900 \
    -p 8501:8501 \
    -p 6080:6080 \
    -p 8080:8080 \
    -e WIDTH=1920 \
    -e HEIGHT=1080 \
    -it ghcr.io/anthropics/anthropic-quickstarts:computer-use-demo-latest
```

One caution accompanies the setting. The demo's README does not recommend sending screenshots at resolutions above XGA/WXGA, to avoid issues related to image resizing. The project's `computer` tool implementation demonstrates how to scale images and coordinates from higher resolutions to the suggested ones.